**Telling the JetBrains plugin how to launch Claude Code**

The JetBrains plugin for Claude Code runs the `claude` command and doesn't bundle the CLI, so it needs an installed CLI that it can find. Running `claude --version` in a terminal confirms the installation. After that, set the path in the **Claude command** field at **Settings → Tools → Claude Code [Beta]**. On WSL, that field takes the following, with your distribution's name in place of `Ubuntu`:

```text
wsl -d Ubuntu -- bash -lic "claude"
```

These steps address the "command not found" error shown after clicking the Claude icon.